**Q: I'm adding custom JSON-RPC methods to my MCP server. Can I name one `events/refresh`? It seems like a natural namespace.**

Pick a different prefix. SEP-3415, the Model Context Protocol (MCP) Events extension proposal, created 2026-10-05 and now in Final status, reserves two namespaces for that extension: the `events/` method prefix and the `notifications/events/` notification prefix. The extension lets an MCP client subscribe to things that happen in an upstream system, and its own methods live under that prefix: `events/list`, `events/poll`, `events/stream`, `events/subscribe` and `events/unsubscribe`. Its notifications, such as `notifications/events/list_changed`, use the reserved notification prefix. A Final SEP is a historical record of the accepted design, so check the current MCP specification and its changelog for authoritative requirements.